**I definitely typed the Mantle variable in one of my terminal windows, but Claude Code acts like I never did. What am I missing?**

Setting `CLAUDE_CODE_USE_MANTLE` somewhere isn't enough, because it has to reach the Claude Code process itself. There are two ways to make sure that it does:

* Confirm that the variable is exported in the shell where you launched `claude`. A variable that was assigned without being exported, or that was set in a different terminal, won't get there.
* Set it in the `env` block of your Claude Code settings file instead.

Afterwards, run `/status`. It should show `Amazon Bedrock (Mantle)`, the label for the Amazon Bedrock Mantle endpoint. If that text is absent, the variable still isn't arriving.